A bootcamp instructor preparing a live demo runs the test session and sees that three of the agent's five commands failed. She assumes her setup is broken.

Those failures are the intended outcome. The NVIDIA OpenShell sandbox quickstart for Claude Managed Agents (anthropics/claude-quickstarts) uses five commands to confirm that `policy.yaml`, the file listing what a sandbox may touch, is being enforced:

| Command | Expected result |
|---|---|
| write to `/workspace`, write to `/tmp` | succeeds |
| write to `/etc` | `Permission denied` |
| `curl https://example.com` | `curl: (7) Failed to connect` |
| `curl https://api.anthropic.com/v1/models` | a 403 body with `"error":"policy_denied"` |

The two `curl` results differ for a reason. The policy allows no host but `api.anthropic.com`, so `example.com` never connects. The second request reaches an allowed host, but `/v1/models` is not an allowed route. The setup skill warns against loosening the policy to make these errors go away.